**Does `output-300k-2026-03-24` give me 300k output tokens on any Claude request?**

Its announced scope was narrower than that. On March 30, 2026, Anthropic raised the cap on `max_tokens`, the parameter that bounds response length, to 300k on the Message Batches API. The change covered two models: Claude Opus 4.6 and Claude Sonnet 4.6. Under that release you needed all three conditions together: a request sent through the Message Batches API, one of those two models, and the `output-300k-2026-03-24` beta header. The higher cap allowed longer outputs in a single turn, and Anthropic named long-form content, structured data, and large code generation tasks as the uses for it.